`httpx2` is the HTTP library underneath the `anthropic` Python package, the SDK for the Claude API, since version 1.0. From that release on, the package is not built on `httpx`. The SDK's timeout class reflects this: `anthropic.Timeout` is `httpx2.Timeout`, so the object created below is an `httpx2` timeout.

```python
import anthropic

timeout = anthropic.Timeout(60.0, read=5.0, write=10.0, connect=2.0)
```